**Keeping a managed agent responsive during tool calls**

An agent in Claude Managed Agents can carry on with its work and reply to your messages even while tool calls are still running. The beta feature behind this is async tools. You enable it at session creation by giving `async_tools` the value `{"type": "enabled"}`. Plan for client changes before enabling it, since the way a client answers tool calls is different in a session with async tools.